**Looking back at a past Zoom webinar**

Who was absent, who took part, how polls came out and what was asked in Q&A can each be retrieved for a past webinar with a GET request in the Zoom Meetings API. Under `/past_webinars/{webinarId}`, the suffix `/absentees` maps to `webinarAbsentees`, `/participants` to `listWebinarParticipants`, `/polls` to `listPastWebinarPollResults` and `/qa` to `listPastWebinarQA`. A fifth suffix, `/instances`, lists past webinar instances and carries the operation ID `pastWebinars`. The partner-built Zoom plugin in Anthropic's knowledge-work-plugins repository catalogs all five.